**Q: We've used Claude in Slack for months, Claude Code in Slack included. I keep hearing about Claude Tag. Will we have to install a second app and export our data over?**

No on both counts. Claude Tag replaces the earlier per-user Claude in Slack, including Claude Code in Slack, in place. Your existing Slack app stays, people keep mentioning the same `@Claude` handle, and no data migrates.

Two things do change: who Claude acts as and who sets it up. The earlier app linked each person's own claude.ai account, and every user set it up individually. Claude Tag has one identity for the team, which an Owner sets up once. That shared identity applies to channels, while one-to-one direct messages still run on the user's own claude.ai account.